`usage` on a Claude refusal records the tokens of the declined request, and it does so identically for refusals that are billed and refusals that are not. Its contents therefore say nothing about whether Claude Platform charged for the attempt. A before-output refusal with a `null` category, for example, still lists its tokens there although it currently costs nothing. Whether a charge applies follows from `stop_details.category` and from whether the model produced output.